Screens of step-by-step narration buried the one thing a property-management startup's engineer needed from her home-made tuning script: did the tenant-message drafter, built on the Claude API, get better this round?

The `/claude-api hillclimb` workflow, which improves an app in rounds against a fixed eval (a scored test suite), splits its output in two. The chat gets one concise update per round, covering what was run, the score, what will be tried next, and a path or link to open. Detail goes into `report.html` and `narrative.md`. The agent running the workflow does not walk through which step it is on, which files it is writing or its internal bookkeeping unless the user asks. The engineer reads a short message after each round and opens `report.html` when a score needs a closer look.